**Output, exceptions and data problems in the pulse day record**

The pulse day record is a handoff contract in the claude-for-manufacturing plugin, part of Anthropic's claude-plugins-official repository. The `morning-plant-pulse` skill writes every field from the report it has just computed, and later runs read the record to draw the trend on the Operations Command Center dashboard. These lines come from the contract's sample record for a complete day:

```yaml
planned_qty: { each: 1530, box12: 520 }
actual_qty: { each: 1502, box12: 509 }
output_provisional: true
exceptions:
  - { ref: WO-88412, kind: late_job, commitment_impact: "Example Hydraulics PO ships 2 days late" }
data_problems_count: 6
```

Planned and actual quantities map a unit to a number. When either field carries two units, as here with `each` and `box12`, the reader draws two series, or one per unit. The figures 1502 and 509 are never added together.

The flag `output_provisional` is true when any match behind the totals rests on a normalization that nobody has approved. In that case the output point in the trend bears the provisional mark, the same mark that the day's report gave it.

`exceptions` is a required list of objects, and every object has three keys: `ref`, `kind` and `commitment_impact`. The sample entry is a late job and its effect on a purchase order. Class 6 records are excluded from this list, with one condition: a class 6 record that carries `contradicted_by` in the dataset does appear, and its `kind` is `one_sided_contradicted`.

`data_problems_count`, also required, is an integer. It reports the count of the numbered data-problems table, meaning classes 1–5 and 8.